A developer setting up thinking for Claude Opus 4.6 has to pick a value for the thinking type. At the model's release on February 5, 2026, Anthropic's advice for Claude API requests was to use this form:

```
thinking: {type: "adaptive"}
```

The older manual form, `type: "enabled"` with `budget_tokens`, became deprecated for Opus 4.6 on that date. The recommended mode shown above is called adaptive thinking.